# Getting Access to Devices: Zoom Probe SDK Permission and Enumeration Failures

Anthropic's knowledge-work-plugins repository on GitHub holds a Zoom plugin in its partner-built directory. The plugin helps plan, build and debug Zoom integrations, and among its files is a troubleshooting guide titled "Probe SDK Common Issues". That guide pairs symptoms with checks for six problems: denied permissions or missing streams, no media devices detected, video diagnostics that fail to render, network diagnostics that never complete, report fields that do not match the app's code, and resources still in use after diagnostics. The first two both concern whether the page can reach a camera, microphone or speaker.

## Permission errors and missing streams

In the first problem, a permission request comes back with an error, or diagnostics receive no stream. The guide directs attention to the page's context, which should be HTTPS, a secure context. It names three insecure situations to rule out: an `http://` page, mixed content, and a blocked iframe permissions policy. Two further checks follow. The browser's own camera and microphone permissions must be granted, and the device must not be locked by another app.

## Empty device lists

The second problem shows up when `requestMediaDevices` returns empty sets for mic, camera or speaker. Here the guide lists four things to confirm:

- The operating system's privacy settings let the browser access devices.
- External USB or Bluetooth devices were connected before the page loaded.
- Virtual device drivers are installed, and the browser recognizes them.
- Browser enterprise policies are not blocking media device enumeration, meaning the listing of available devices.

The symptom determines which set applies: an error or absent stream leads to the context, permission and lock checks, while an empty device list leads to the operating system, hardware, driver and policy checks.